The NetSuite SuiteCloud plugin, listed on the Claude marketplace, includes skills that support key areas of SuiteCloud development. Its listing gives eight such areas as examples: SuiteScript, SDF, UIF SPAs, security, permissions, documentation, modernization and SAFE Guide best practices. Because the list is introduced with "such as", these eight illustrate the areas that the plugin's skills support and are not presented as a complete inventory.